The maker of an escape-room design assistant hopes to show the agent's pending question straight from the notification that says it has paused. The `session.status_idled` webhook of Claude Managed Agents doesn't contain it. Anthropic sends this event when the agent awaits input or has paused at its session budget, and its `data` object has five fields:

```json
{
  "type": "session.status_idled",
  "id": "session_01XYZ...",
  "session_id": "session_01XYZ...",
  "organization_id": "8a3d2f1e-...",
  "workspace_id": "c7b0e4d9-..."
}
```

`id` is deprecated and repeats the session ID, so `session_id` is the one to use, as in the Python SDK call `client.beta.sessions.retrieve(data.session_id)`. To learn why the agent stopped, list the session's events and check `stop_reason` on the latest `session.status_idle` event; the session object has no such field. With async tools, the webhook might not fire for a call that waits on the application.